**Design note: a question-answering assistant over one long book**

*Goal.* Readers ask questions about a single illustrated book, and Claude answers through the Messages API.

*Content strategy.* The whole book goes into the prompt. Prompt caching, which reuses an already processed prompt prefix, makes it possible to include complete long-form material, images included, without increasing response latency. The same design serves papers, documentation and podcast transcripts.

*Examples.* Prompts often carry only one or two sample answers. With caching, a set of 20+ diverse, high-quality answers can give better performance, and extensive instructions and procedures can accompany them. The assistant therefore includes a full answer guide.

*Ordering.* Caching works best on stable, reusable content placed at the beginning of the prompt. The layout is:

1. System instructions and the example answers
2. The book's text and images
3. The reader's question

*Breakpoint.* The explicit breakpoint, a `cache_control` marker on a content block, sits on the last block of the book. That is the final block shared by all requests. The question differs each time and stays after the marker.

*Images and settings.* Whether images are present must not vary, because a change in their presence or absence anywhere in the prompt invalidates the cache and forces a new entry. A change to `tool_choice` has the same effect. The thinking configuration and `output_config.effort` are also held constant between calls.

*Operation.* The team analyzes cache hit rates on a regular schedule and adjusts the layout when needed.